A fundraising assistant reaches the question about what his team produces and types "monthly reports." Those two words could mean a one-page summary or a week of labor, and nothing in them tells a reader which.

When filling out a workflow improvement template for Claude in Claude.ai, he should be specific about frequency and volume, because that detail helps Claude design solutions that match the organization's scale. A stronger entry looks like this: "15-page donor report, created by 5th of each month, typically takes development director 8 hours, uses data from 3 different spreadsheets."

That version states the size of the output, the deadline, the person responsible, the hours spent, and the number of data sources. The assistant rewrites his answer with his own team's figures before bringing the completed template back to Claude.